**`timeouts.upstream_ttfb_ms`**

`timeouts.upstream_ttfb_ms` in the Claude apps gateway's `gateway.yaml` is the longest the gateway waits for an upstream's response headers, known as time to first byte. An upstream is the provider to which the gateway sends inference. The default is 120000. After the headers arrive, the response body streams with no wall-clock cap. When the key is unset, the default covers only `provider: anthropic` upstreams, and the gateway waits up to one hour for a response to start on every other provider.

```yaml
timeouts:
  upstream_ttfb_ms: 120000
```